Your Enterprise Frontier Safeguards bucket is the customer-owned storage that Anthropic writes to for an EFS (beta) workspace on Claude Platform on AWS. If it stops working, Anthropic can't write data to it for as long as the failure lasts. Data caught in the failure isn't kept indefinitely: whatever Anthropic hasn't recovered is deleted about 1 day after that data was sent. Tell your Anthropic account team as soon as you notice the problem.